Because webhooks in Claude Managed Agents are still a beta feature, using them involves a beta header, the means by which Claude Platform opens features that are not yet in the standard API. One header value is required, and it is named after Managed Agents rather than after webhooks. For the Claude API and for Claude Platform on AWS, that value is `managed-agents-2026-04-01`.